**Runbook: Matching the Compaction Beta to Your Tool Runner Code**

Use this procedure when a long-running agent on the Claude SDK tool runner (the beta helper that runs the tool-calling loop for you) needs compaction, meaning its growing conversation is condensed.

**Step 1. Check for the retired option.** Search for the runner's client-side compaction setting. It no longer exists in Python SDK 1.0.0 or later, nor in the TypeScript and Ruby releases that send API version `2026-10-21`. Code that relies on it moves to one of the two routes below. The runner itself can stay.

**Step 2. Pick a route and its beta.** The two routes use different beta names.

| Route | What you use | Beta |
|---|---|---|
| Server-side | a `compact_20260112` edit in `context_management` | `compact-2026-01-12` |
| At a moment you choose | `compact_before_next_turn()` or `compactBeforeNextTurn()` | `compact-2026-09-04` |

Sending `compact-2026-01-12` does not satisfy the two methods in the second row.

**Step 3. Verify the package version for the second route.** `compact_before_next_turn()` needs the Python `anthropic` package at 1.7.0 or later. `compactBeforeNextTurn()` needs `@anthropic-ai/sdk` at 0.127.0 or later. A Python project on a release between 1.0.0 and 1.7.0 has lost the client-side option and does not yet have the method, so it upgrades or uses server-side compaction.

**Step 4. Verify model and platform for the second route.** The Availability section at `https://platform.claude.com/docs/en/build-with-claude/compaction-on-demand` names the models and platforms that support it.

**Step 5. Leave streaming in place.** The runner supports streaming as well as compaction, so neither feature is a reason to rewrite the agent as a manual loop.